Many Brazilian law firms need sensitive client data kept in their own data centers because of strict professional confidentiality obligations and data protection rules, according to a company that develops AI for the legal sector. That company said AWS's expertise in deploying and operating AI Factories lets it "bring frontier AI like Claude to high-stakes legal work without compromising data sovereignty." The statement came from Forlex, quoted when Anthropic announced Claude via AWS AI Factories.